Volunteers on a transit-timetable project spend evenings hand-checking each defect that their parallel Claude workers flag. Anthropic's orchestration mode example (Python, `claude-opus-5-6`) automates that skeptical second look with adversarial verification. Once the first wave of subagents completes, a second wave reuses the same subagent path, with bash and the `report_findings` tool, and tries to refute each result. `verify_prompt_for(subtask, result)` builds the prompt, which opens with these instructions:

```python
"Adversarially verify the subagent result below: try to REFUTE it. Re-derive the "
"claims yourself with bash rather than trusting the result, and look for evidence "
"that contradicts them. Default to refuted if uncertain. Call report_findings with "
"summary 'refuted: <why>' or 'confirmed: <why>', citing the file:line or command "
"output that decided it.\n\n"
```

Every verifier works the claims out again from the project's own files and defaults to refuted when uncertain. The extra wave adds subagent conversations and therefore token usage.